Fifty-three lines of TypeScript ended a failure that had gone unseen for 35 days, according to Michael Carpenter of Twilio. Nothing had signalled the problem: each time, Claude Code spawned the server process, received EOF and carried on, showing neither a warning nor an error. The fault dated from the day of configuration. The broken component was the MCP server wrapping Twilio's APIs in Carpenter's development system, the Feature Factory.